`BetaSpendLimitIncreaseRequest` is the object type returned by the Claude API's Get Spend Limit Increase Request endpoint. It represents the spend limit increase request fetched with `GET /v1/organizations/spend_limit_increase_requests/{spend_limit_increase_request_id}`. The Claude API reference places this endpoint among its beta organization endpoints, so both the operation and the object it returns are part of the beta API.